# Routing rules: choosing the payer in a back end that uses Linked billing

A back end that uses Linked billing, in beta on the Claude API, has to decide for every request whether the developer or a linked customer pays. These rules cover requests sent as the operator service account, the non-human account in the developer's Claude organization that can bill linked customers.

Every request for a linked customer carries the `anthropic-user-profile-id` header, which names the user profile, the developer's record for that customer. The header identifies the customer, while the body selects the payer:

| Request body | Who pays |
| --- | --- |
| `billing_policy` sets `bill_to` to `user_profile` | The customer |
| `billing_policy` sets `bill_to` to `self` | The developer |
| No `billing_policy` | The developer |

**Rule 1: the customer's organization can't be billed this way.** An organization billed through a cloud marketplace is one example. Send the request as developer-paid.

**Rule 2: the endpoint can't bill a customer.** Message Batches is one example. Send the request as developer-paid here too.

**Rule 3: both can be billed.** Follow the product's own policy. A developer might charge a customer for report generation and absorb the cost of an in-app help assistant, since one customer's usage can be divided between the two payers.

**Rule 4: a customer-paid request is refused.** When Anthropic can't bill the customer, the Claude API rejects the request and never shifts the charge to the developer. Any fallback is the back end's explicit choice: it can send the same request again as one that the developer pays for.

**Exception.** If Anthropic has limited the developer's organization to billing customers, the developer can't pay for requests itself, so the developer-paid paths above aren't available.